**`fallbackState` and `fallback_state` request options**

`fallbackState` (TypeScript and PHP) and `fallback_state` (Ruby) are the request options that pass state to the Claude SDKs' beta refusal fallback middleware, the component that retries refused requests on another model.

- **TypeScript:** create the state with `new BetaFallbackState()` and pass it as `fallbackState`.
- **PHP:** create it with `new BetaFallbackState()` and pass it as `fallbackState`, or as the constructor's `state`.
- **Ruby:** create it with `Anthropic::BetaFallbackState.new` and pass `request_options: {fallback_state: state}`.